**How to review reporting, telemetry and scanning settings for Claude Desktop v18.19841.1**

These steps apply to administrators of third-party (3P) deployments of Claude Desktop. They follow the changes released on 2026-12-01.

1. **Decide on crash and error reports.** In a breaking change, the release sent these reports to claude.ai instead of Sentry, so blocking the Sentry hosts no longer stopped them. Set `disableEssentialTelemetry` to `true` to stop the reports. Allow `claude.ai` to keep them. The Sentry hosts can be removed once every device has updated.

2. **Know what stays on the device.** Devices that block essential telemetry began to log app crashes and some errors locally without sending them. They also kept crash dumps on disk until those dumps were logged, and a crash dump can hold conversation text.

3. **Use the diagnostic report when investigating a crash.** The release added details of recent app crashes and errors to it.

4. **Check `otlpContentCapture`.** Where this setting lists `assistantResponses`, `userPrompts` or `toolDetails`, Claude became able to send the user messages during a Cowork task. A collector that captures Claude's responses received each of those messages as a response. With `toolDetails` alone, only the length of the message was recorded.

5. **Choose whether to scan skills.** The `skillScanningEnabled` setting lost its Beta label and skill scanning became generally available. General availability did not enable it: scanning stays off until an administrator turns it on.